Getting from prototype to production without waiting for more hires is a lean team's problem, along with shipping features in a growing codebase and migrating legacy code left from the minimum viable product (MVP) period. That work calls for codebase access, diffs, git, Plan Mode, and a choice of local, IDE, or sandboxed cloud environments. Anthropic's guide for founders, "The Founder's Playbook: Building an AI-Native Startup," points engineers with these software tasks to its agentic coding environment, Claude Code.